**Q: Which hash algorithm does Anthropic require for the email and name hashes on Claude API user profiles? I figured there's a mandated one.**

There isn't. Anthropic does not prescribe the hash function for `external_user_details.email_hash` or `external_user_details.name_hash`, and it treats both values as opaque strings. Your platform computes them: `email_hash` from the entity's email address and `name_hash` from the entity's name. Each must be 1 to 255 characters long, and both are optional on `POST /v1/user_profiles`.

```json
{
  "external_user_details": {
    "email_hash": "<hash of the email address>",
    "name_hash": "<hash of the name>"
  }
}
```

Neither can be sent under the legacy `user-profiles-2026-03-24` or `user-profiles-2026-08-18` beta headers, which don't accept `external_user_details`.